Two starting points are contrasted in one Claude marketplace listing: a cold database on one side, and the demand a company's own website already generates on the other. The listing favors the second, presenting its connector as a way to begin with companies that are already visiting the site. This is the vendor's own pitch, and the vendor is Leadfeeder, whose connector brings that visitor information into Claude.